A negotiation in which the other party can answer back, and in which a deadline limits what the next move can be, is the case one Claude marketplace skill was written for. Its stated use is negotiation strategy in exactly that setting. The skill is `what-if-the-tactician-built-this`, and it is the only item included in the plugin What If the Tactician Built This by Lex from SigmaStudioz.